`rate_limit_error` is the error type that Claude Managed Agents (beta) returns, with HTTP status `429`, when an organization exceeds a rate limit. The response also has a `retry-after` header whose value is the number of seconds to wait before retrying. The Anthropic SDK reads that header and retries on its own. The body follows the standard error envelope, shown here with placeholder values:

```json
{
  "type": "error",
  "error": { "type": "rate_limit_error", "message": "..." },
  "request_id": "req_..."
}
```